Exit code 2, and no results at all: that is what the maker of a crossword-clue generator sees when the next eval run starts. In the previous `/claude-api hillclimb` round, a search-and-replace had accidentally touched a grader file listed in `_state.json.harness_paths`.

The eval scaffold's harness-integrity gate caused the stop. The runner hashes itself, any lockfile beside it or in the directory it is run from, and the files in `harness_paths`. It exits 2 when that hash no longer matches the one last recorded with `--approve-harness`.

An edit to a listed harness file therefore blocks the next run, whether it was an accident or a proposal from the analyzer, the loop's only subagent. The run stays blocked until the user has seen the diff and said OK. Running `--approve-harness` is left to the user, never to an unattended round.